**Getting a connector's app back after blocking it in Claude**

If you blocked the tool that opens an interactive connector's app and now want that app in your Claude conversations again, return to the setting where you chose **Blocked**. Switching the tool to one of the other permissions lets Claude use it again. This works in claude.ai, the desktop app, and Claude for iOS and Android. For example, someone who blocked the tool behind a task tracker's app goes back to that connector's tools and picks a new value for it: **Needs approval** or **Always allow**.